**Questions and answers: first steps in lowering Claude API input cost on an unlaunched project**

*The application has never served traffic. How can anyone tell whether prompt caching works?*
Caching is verified from usage figures, not from code review, and a project with no usage history has to generate some. The tool for that is a cache probe: a small scratch script written for the project's own stack. It submits a single representative request, submits the same bytes again, and sets the usage of the two responses side by side.

*Is the probe free to run?*
No. Both requests are real Claude API calls and spend real tokens.

*Can it change application data?*
It can. Running the probe may execute the project's tools. If any tool in the request mutates state, aim the probe at a scratch environment instead of the live one.

*Once caching is confirmed, what reduces input tokens further?*
The guiding principle is progressive disclosure: give the model what the task needs and let it fetch the remainder on demand. A large reference document can move behind a tool or skill. Rarely used tool definitions can load through tool search with `defer_loading`. Large tables can go through the Files API plus code execution, so that only the answer enters context.

*Should every one of those techniques be applied?*
Each has conditions under which it should be skipped. Leave the reference document in place when most calls consult most of it, since a document in the cached prefix is cheap, or when an eval shows misses on cases that depend on rules the model now has to look up. Tool search pays once schemas pass roughly 10K tokens and is overhead below that. The sandbox route only adds tokens when there is nothing to extract or compute.